The usage event and the metric that Claude for M365 reports for a tool call that never finished overlap in five added fields: the Office app that ran the call, the tool's name or its fixed label, whether an extra protection for the scripts Claude runs was on for the pane, whether the build that found the record started the call (yes, no, or unknown), and a range for the time from the call's start until the record was found. Only the usage event adds the app's version, the pane's and conversation's IDs, and the exact time. Neither carries the document's path.